**Q: I'm hooking up an MCP server in Claude for Government. Its login provider had me create an app and gave me a client ID. There are two OAuth choices, so which one is mine?**

Yours is **OAuth (pre-registered app)**. Use it whenever the sign-in provider has you create an app and copy its client ID. Members still sign in individually, but they do so through the app you registered with the server's sign-in provider ahead of time. The other choice, **OAuth (members sign in)**, is for providers that let apps register themselves through dynamic client registration. Check also whether your provider requires a client secret. Neither OAuth option stores one, and members can't connect to a server whose provider requires it.